**Test plan for a parser of Claude API code execution responses**

A parser for the code execution tool, the server-side tool that runs Claude's code in a sandboxed container, has to cope with text and tool blocks arriving interleaved in one response. The cases below cover the shapes it should handle.

*Case 1: mixed ordering.* Feed it a `text` block, a `server_tool_use` block, a result block and another `text` block. The parser should show `text` as Claude's explanation and record `server_tool_use` as the action Claude is taking.

*Case 2: a file operation.* A `text_editor_code_execution_tool_result` block should be treated as the outcome of work on a file.

*Case 3: failed code.* Supply two `bash_code_execution_tool_result` blocks, one from a successful run and one from a failed run. The parser must tell them apart by `return_code`.

*Case 4: the second output type.* Code output does not always arrive as `bash_code_execution_tool_result`. When another tool in the request names code execution in its `allowed_callers`, a `code_execution_tool_result` block is possible, and the parser should accept it as code output too.

*Case 5: encrypted output.* Place an `encrypted_code_execution_result` inside a `code_execution_tool_result`. It carries `encrypted_stdout` where `stdout` would otherwise be, so a parser that insists on `stdout` fails this case.

*Case 6: a hostile filename.* Give the download step a name such as `../../settings.txt`. This is a path traversal attempt: the name points outside the intended folder. The step passes only if it reduces the name with `os.path.basename()` in Python (or `path.basename()`) before writing, and saves the file inside a dedicated output directory.